**Where a `capp_` identifier goes**

An identifier beginning with `capp_` names a Bundle in the Claude API's beta Claude Tag endpoints. When you call Get Bundle Target to read one of that Bundle's attachments to a Slack channel or workspace, this string tells the request which Bundle you mean. It travels in the URL `/v1/organizations/claude_tag/bundles/{bundle_id}/targets/{target_id}` as the path parameter `bundle_id`.